Because it writes nothing, one chain in Claude for Manufacturing has no point at which it stops for approval. Its page may list items as proposed and awaiting approval, yet `approval-gates.md`, the plugin's shared file on approvals, does not count such a listing as a gate. The chain in question is Chain 3, which runs overnight with nobody attending it.